It's launch day for a trivia app, and the team wants to watch token consumption through the afternoon. Claude Platform's beta endpoint `/v1/organizations/analytics/usage` is too slow for this, as its data typically lands within 4 hours and can take up to 24.

For today's tokens, the legacy Admin API report `GET /v1/organizations/usage_report/messages` fits better. Call it over raw HTTP, since it isn't in the SDKs, with `bucket_width=1h` or `bucket_width=1m`. It lags by about 30 minutes, and a bucket appears only after it ends, so the current hour won't show under `1h`. With `1d` the report stops at the last UTC midnight and shows nothing from today. Keep repeated polling to about once a minute.

Console organizations and Claude Models on Google Cloud (Anthropic managed) have this report; Claude Platform on AWS doesn't.